**`type` is not read in managed server entries**

`type` is the field name that a plugin's `.mcp.json` file uses. Claude Desktop on 3P doesn't read it in `managedMcpServers`, the key that holds the MCP servers an organization deploys to its users. A managed entry uses `transport` in its place:

```json
{
  "name": "internal-search",
  "transport": "http",
  "url": "https://mcp.example.corp"
}
```

An entry for a server that isn't built in and that has only `type` lacks the required field, so the server can go missing with a configuration error.